**One handler, several kinds of file**

Mirela's document assistant worked well on Markdown files, then crashed the first time it opened a screenshot. Her Python handler always reached for `output["file"]["content"]`.

In the Claude Agent SDK for Python, the `Read` tool returns a different shape depending on what Claude read. The top-level `type` key identifies which one arrived: `"text"`, `"image"`, `"notebook"`, `"pdf"` or `"parts"` (a PDF with pages extracted as images). Versions before Claude Code v2.1.317 have a sixth, `"file_unchanged"`. Only the `"text"` shape has a `content` key, so she branches on `type` first.

```python
def describe(output: dict) -> str:
    kind, file = output["type"], output["file"]
    if kind == "text":
        return file["content"]
    if kind == "image":
        return file["type"]
    if kind == "notebook":
        return f"{len(file['cells'])} cells"
    if kind == "parts":
        return f"{file['count']} page images"
    return file["filePath"]  # "pdf" or "file_unchanged"
```